**Keeping code execution files between Claude API requests**

A file that Claude's code execution tool writes in one Messages API request can be read in a later one if both requests share a container, the sandbox where the code runs. Resending the earlier messages is not required for file access. Take the first response's container ID and supply it as `container`. This Python SDK example saves `/tmp/number.txt` and then reads it back.

```python
client = anthropic.Anthropic()
tools = [{"type": "code_execution_20250825", "name": "code_execution"}]

response1 = client.messages.create(
    model="claude-opus-5-6",
    max_tokens=4096,
    messages=[{"role": "user", "content": "Save a random number to '/tmp/number.txt'"}],
    tools=tools,
)

response2 = client.messages.create(
    container=response1.container.id,
    model="claude-opus-5-6",
    max_tokens=4096,
    messages=[{"role": "user", "content": "Square the number in '/tmp/number.txt'"}],
    tools=tools,
)
```